**Q: Can a Managed Agents agent fetch whatever URL it comes up with? And if not, how do I point it at a specific page?**

It can't. Since October 7, 2026, the `web_fetch` tool in Claude Managed Agents retrieves only URLs that have already shown up in the session. The restriction lowers the risk of data exfiltration. Places that qualify include the text of a user message, a `web_search` result, and a page that an earlier `web_fetch` call returned.

When you have a particular page in mind, write its URL into the text of a `user.message` event. Other limits still apply afterward: in a cloud environment with `limited` networking, the URL's host must also match `allowed_hosts`.